Claude's code execution tool is metered by time, apart from token usage, when the API request has neither `web_search_20260209` nor `web_fetch_20260209` (nor a later version of either). The terms are:

- Minimum execution time: 5 minutes.
- Free allowance: 1,550 hours per organization each month.
- Beyond the allowance: $0.05 USD per hour, per container.
- Files in the request: they are preloaded onto the container, so time is billed even if the tool is never called.